A project that would once have needed multiple quarters was deployed in weeks by one CircleCI team. The tool it delivered does four things: scanning for code issues, analyzing downstream SQL dependencies, flagging query optimizations and generating impact summaries. The case study on CircleCI's use of Claude describes it as an AI-powered PR review system, where PR stands for pull request.